**Checking ZDR eligibility for document-grounded requests**

Whether a `/v1/messages` request with cited documents fits zero data retention (ZDR) depends on two checks. The first concerns the model: if it is one of the Covered Models, restrictions apply. The second concerns the feature that makes Claude return the exact supporting passages from those documents. That feature, citations, is ZDR eligible on this Messages API endpoint, subject to the Covered Models restrictions.